Staff at a university library retype loan records from a web catalog into a desktop program by hand. A developer wants Claude to do it. He was told only that the campus uses Microsoft Foundry, and he had planned on Claude Fable 5.1.

He should first find out which Foundry hosting he has. The browser and computer use SDK toolsets, the Python and TypeScript classes that let Claude operate a browser or desktop he supplies, have a different model list for each.

On Microsoft Foundry (hosted on Azure), the toolsets are in beta through the Messages API for Claude Opus 5.5, Opus 5, Opus 4.8, Sonnet 5.6, Sonnet 5.5, Sonnet 5, and Haiku 5.5. That list has no Fable model, no Mythos model, and no Opus 5.6, all of which Microsoft Foundry (hosted on Anthropic) supports. If the campus is Azure-hosted, he chooses from those seven, for example Claude Sonnet 5.6.